**Which Zoom bot can chat, react or control recording**

Sending chat messages and reactions, and controlling recording in full (local, cloud, raw), are abilities that the Zoom plugin's comparison table assigns to a bot that appears in the meeting as a visible participant, the Meeting SDK bot. The table, found in Anthropic's knowledge-work-plugins repository, lists "Cannot interact" and a recording control of "None (read-only)" for the other kind. That invisible, read-only kind is the RTMS bot, named for Zoom's Real-Time Media Streams.